**Q: My team keeps flipping between apps to remember what we decided last time before walking into the next meeting. Am I right that the Otter.ai plugin is meant to let us do that prep inside Claude?**

Yes, that is the purpose the Otter.ai listing in the Claude marketplace gives. It says Otter's MCP Server, which connects to Otter.ai's meeting intelligence platform, "helps teams review past discussions and prepare for meetings without leaving Claude." The claim rests on what the server provides: tools for finding meetings by date, participants, or topics, along with access to full transcripts, summaries, and action items. A team could find an earlier meeting on a subject, read its summary and action items, and prepare for the follow-up, all within Claude.